**Telling whether a project has encryption keys configured**

A Google Cloud project with a customer-managed key in one or more regions for Claude on Google Cloud's Agent Platform shows `"type": "enabled"` in the `cmek` field of its beta Google-managed project data controls. With the control off and no keys, the type is `disabled`. In the enabled form, expect gaps in both per-region maps. A region without a key is omitted from the map of External Key IDs (`ekey_...`), called `external_key_ids`. A region not offered to your organization can be absent from the map of region statuses, called `status`.